A TRES Finance workbook with `Chart of Accounts Summary` plus `raw_data` containing Configuration Status is ERP Pre-Sync, and `Overview` plus `raw_data` containing Safety Check is Asset Roll Forward. The set `Fiat Value Summary`, `Amount Summary By Application`, `Amount Summary` and `raw_data` points to Asset Balances - Archives, while `Asset Balances - PT`, `Cost Basis` and `raw_data` point to Asset Balances V2. Realized Gains & Losses shows `Summary Per Asset`, `Summary Per Year`, `Summary per Tx Activity` and `raw_data` containing Realized Gain. All five signatures come from tres-report-analyzer in the TRES Finance plugin for Claude Code.